"Build an agent that thinks across tool calls", Anthropic's Claude Platform tutorial on reasoning inside a tool loop, supports fourteen models outside the 4.x group. By family, they are:

- Fable: `claude-fable-5-2`, `claude-fable-5-1`, `claude-fable-5`
- Mythos: `claude-mythos-5-2`, `claude-mythos-5-1`, `claude-mythos-5`, `claude-mythos-preview`
- Opus: `claude-opus-5-6`, `claude-opus-5-5`, `claude-opus-5`
- Sonnet: `claude-sonnet-5-6`, `claude-sonnet-5-5`, `claude-sonnet-5`
- Haiku: `claude-haiku-5-5`

Several 4.x models are supported in addition to these.